**Q: I'm new to skill versions. In the Anthropic TypeScript SDK's beta methods, do I always pass the skill ID first?**

Only for two of these calls. On `client.beta.skills.versions`, `create` and `list` take the `skillID` first and target /v1/skills/{skill_id}/versions. `create` uses POST and returns a `BetaSkillVersion`, and `list` uses GET and returns a `BetaSkillVersionsPageCursor`.

`retrieve` and `delete` address one specific version, and their first argument is the `version`. They send GET and DELETE to /v1/skills/{skill_id}/versions/{version}. You get a `BetaSkillVersion` from `retrieve` and a `BetaDeletedSkillVersion` from `delete`.

```ts
client.beta.skills.versions.create(skillID, { ...params });
client.beta.skills.versions.list(skillID, { ...params });
client.beta.skills.versions.retrieve(version, { ...params });
client.beta.skills.versions.delete(version, { ...params });
```